**Q: An old team wiki of ours lists an "Unsupported platform ... No compatible Claude Code binary found" error for the VS Code extension. A colleague now sees "The Claude Code program for this computer ... could not be found." Are those two separate bugs?**

They are the same error under different wording. Before v2.1.290, the Claude Code VS Code extension reported it as:

```text
Unsupported platform: <platform>-<arch>. No compatible Claude Code binary found.
```

The newer wording names the build the computer needs, for example:

```text
The Claude Code program for this computer, the Linux (linux-x64) build, could not be found.
```

Either text means the extension looked for the copy of Claude Code bundled inside it and found none built for that computer. Your wiki entry can list both wordings together.